**Does the Zoom plugin have anything on how a Mac app using the Meeting SDK should be structured over its lifetime?**

Yes. The Zoom plugin, which lives under `partner-built/zoom-plugin` in Anthropic's knowledge-work-plugins GitHub repository, includes a reference called macOS Lifecycle Workflow inside its Meeting SDK skill. The file is `skills/meeting-sdk/macos/concepts/lifecycle-workflow.md`.

The reference has two parts. One is a core sequence of six steps for a Zoom Meeting SDK app on macOS, running from app startup and SDK initialization through to SDK cleanup and process teardown. The other is a list of four failure domains, meaning the categories in which such an integration goes wrong, beginning with auth/signature mismatch. The plugin as a whole is a Claude plugin for planning, building, and debugging Zoom integrations.